**Enterprise plan, my role says Custom. Can't turn on Claude's memory. Colleagues can. Why?**

Check your custom roles. Members of Claude Team and Enterprise plans can turn memory, the feature that carries context from chats into new conversations, on or off for themselves unless it's turned off for their organization. Since your colleagues can use it, it's evidently not off for the whole organization.

Enterprise plans have an additional requirement: a member whose role is set to Custom also needs memory in one of their custom roles. If none of yours includes it, that explains what you're seeing. Once one does, you can turn on Generate memory from chats in Settings > Your Claude (Settings > Memory in the older Settings layout).